A data engineer at a publishing house notices that her Claude API usage chart ends earlier than the date range she requested. No error appeared. Her script simply read the first response and quit.

The `usage_report/messages` endpoint of Anthropic's Admin API is paginated, meaning that a long report arrives in several responses. The `has_more` field says whether more data exists, and `next_page` holds the value to send as the `page` query parameter in the following request. All other parameters stay the same. In Python, with an Admin API key (`sk-ant-admin...`):

```python
import os
import requests

url = "https://api.anthropic.com/v1/organizations/usage_report/messages"
headers = {
    "anthropic-version": "2023-06-01",
    "x-api-key": os.getenv("ANTHROPIC_ADMIN_API_KEY"),
}
params = {
    "starting_at": "2025-06-01T00:00:00Z",
    "ending_at": "2025-06-04T00:00:00Z",
    "bucket_width": "1h",
}
first = requests.get(url, headers=headers, params=params, timeout=30).json()
if first.get("has_more", False) and first.get("next_page"):
    next_params = params.copy()
    next_params["page"] = first["next_page"]
    second = requests.get(url, headers=headers, params=next_params, timeout=30).json()
```

She repeats that step until `has_more` is false.